Looking up staff in a Planday account through Claude involves the tools `list_employees` and `list_departments`. When the question concerns working-time rules, the relevant tools are `get_working_time_rule` and `list_working_time_rules`, and for absence they are `list_absence_policies` and `list_absence_accounts`. Each of these belongs to Planday, the early-access scheduling integration that is listed in the Claude marketplace.